**Q: I'm new to this and not a designer. How does Claude figure out my brand colors when I set up the Small Business plugin?**

Anthropic's brand-style skill gives you two routes. You can paste a link to your website, and Claude fetches the site with the WebFetch tool to pull the logo URL, the tagline and the primary brand colors, which it takes from the CSS, the theme or the social-preview image. Pasting the link is all you do. You can also describe the look in ordinary words, such as "navy and warm gray," "forest green and cream" or "like a modern law firm," and the skill has Claude translate that description into real colors itself.